# After the upgrade: a conversation about Claude Fable 5.1 and Claude Fable 5.2

Two engineers compared notes a week after changing `claude-fable-5-1` to `claude-fable-5-2` in their coding assistant.

**Ana:** The rates dropped, correct?

**Ravi:** Yes. Claude Fable 5.2 and Claude Mythos 5.2 charge $8 per million input tokens and $40 per million output tokens, in USD. Claude Fable 5.1 and Claude Mythos 5.1 charge $10 and $50. The cache read multiplier did not move: hits and refreshes cost 0.025 times base input on all four models.

**Ana:** Our prompt says "answer directly without deliberating," yet trivial questions now come with thinking.

**Ravi:** Claude Fable 5.1 usually follows that line. In Anthropic's testing it didn't stop Claude Fable 5.2 from thinking at `medium` effort and above. We run at the default, `high`, where Claude Fable 5.2 thinks before almost every reply. For easy turns that take too long or cost too much, we should set a lower effort level.

**Ana:** A tester also reported that the assistant looked idle.

**Ravi:** It may have been calling tools. Claude Fable 5.2 can work through a long run of tool calls while writing little for the user, and its first call might come with no statement of what it's about to do.

**Ana:** And the review where it described a bug beside its change and didn't fix it?

**Ravi:** Our prompt never says who owns the code. When prompts left that out in Anthropic's testing on small coding tasks, Claude Fable 5.2 tended to build on the existing structure and to report nearby problems instead of fixing them. We should add a sentence about ownership.